# Code review: answering custom tool calls from workflow run threads

This Python SDK handler serves a Claude Managed Agents session (beta) whose agent starts workflow runs, which are background executions of multi-agent programs. `call_tool` is the application's own function.

```python
pending = []
for event in stream:
    if event.type == "agent.custom_tool_use" and event.evaluated_permission == "allow":
        pending.append({
            "type": "user.custom_tool_result",
            "custom_tool_use_id": event.id,
            "content": [{"type": "text", "text": call_tool(event.name, event.input)}],
        })
    elif event.type == "session.status_idle" and pending:
        client.beta.sessions.events.send(session_id, events=pending)
        pending = []
```

**Correct:** Calls from a run's threads arrive on the primary stream, with `session_thread_id` naming the thread, and the event's `id` is the right value for `custom_tool_use_id`. A tool confirmation uses `tool_use_id`.

**Problem 1, timing:** The session can remain `running` while the run's other threads work, so holding answers until `session.status_idle` leaves the calling thread waiting. Reply on arrival.

**Problem 2, batching:** When the server refuses one event, it refuses the entire request. Give each result its own request.

**Problem 3, late results:** After the server archives a thread, a result for one of its calls does nothing and can return 400. Catch `anthropic.BadRequestError`, look up the thread in the thread list, and discard the result if the status is `terminated`. Late confirmations behave differently: they return 200, which is no proof that the tool ran.

**Problem 4, no cancel path:** Calls can still be waiting after an interrupt, and every one must be answered. Deny a call that asks for confirmation. For an allowed custom call, send an error result that gives the reason:

```python
client.beta.sessions.events.send(
    session_id,
    events=[
        {
            "type": "user.custom_tool_result",
            "custom_tool_use_id": event.id,
            "is_error": True,
            "content": [{"type": "text", "text": "Cancelled: the user interrupted."}],
        },
    ],
)
```